# Reading a session log: four turns of computer use

This illustrative log follows `claude-opus-5-6` on the Claude Messages API with the `computer_toolset_20260801` toolset. The user has asked for a cat picture to be saved to the desktop.

**Turn 1.** The model first weighs whether desktop actions can serve the request. They can, so `stop_reason` is `tool_use`, and the single call is `screenshot`. The application returns an image.

**Turn 2.** The response opens with a `text` block, "I'll open the web browser to find a picture of a cat.", followed by two calls. The first reads:

```json
{
  "type": "tool_use",
  "id": "toolu_01WkoTUvSHDzTBu2xnGk8Ep8",
  "name": "left_click",
  "toolset_name": "computer",
  "input": { "coordinate": [512, 742] }
}
```

The member tool appears in `name`, and the application selects its handler from `name` and `toolset_name` together. The second call is `screenshot`.

**Turn 3.** A batch, meaning several calls in one response, arrives: `left_click`, `type`, `screenshot`. The click works and `type` fails. The application halts without taking the screenshot, yet it sends three results. The click gets `OK`. The `type` call gets `is_error: true` with a description of the fault. The screenshot gets `is_error: true` with `Not executed: an earlier computer action in this turn failed.`

**Turn 4.** From those results `claude-opus-5-6` can tell what succeeded, what failed and what was skipped, and it plans again on that basis.

No user message was typed between these turns. Running calls and analyzing results, repeated in this way, make up the agent loop. A `tool_use` stop reason sends the application back to run more actions, and the loop finishes when the model answers the user in text.